# An edit, an omission or a move, and then a 400

Rewording an earlier message after Claude has reasoned about it, leaving out a thinking block from the middle of the history, and shifting such a block to another position all lead to the same Claude API response: status 400, with text saying the block "is bound to a different conversation". On models like `claude-haiku-5-5` and `claude-opus-5-5`, each thinking block is tied to what came before it. The mechanism that verifies this tie is the prefix check of preserved thinking.